Whenever a consulting firm wins a client project, Leila configures Claude in the project's Slack channel by hand, then adjusts it and eventually retires it. She wants the firm's project tracker to do that work.

The Claude Tag API fits, provided the firm is on a Claude Enterprise plan; it is in beta. Five channel endpoints under `https://api.anthropic.com/v1/organizations/claude_tag` cover the cycle:

- `POST /slack_channels` sets up a channel.
- `GET /slack_channels` lists a workspace's channels or finds one.
- `GET /slack_channels/{id}` reads a channel's settings.
- `POST /slack_channels/{id}` changes those settings.
- `DELETE /slack_channels/{id}` removes the channel, which can't be undone.

The `{id}` is the `slch_` identifier returned at setup. Setup doesn't add Claude to the channel in Slack, so someone in the channel still does that, and for a private channel Claude must be added first.